One eviction matter at a clinic is moving to a different student, and the third-year who has handled it needs to write up that file alone, leaving everyone else's cases untouched.

The `/semester-handoff` skill in Anthropic's legal-clinic plugin (Claude for Law School Clinics, in the anthropics/claude-for-legal repository) writes end-of-semester transition memos, and it accepts two optional arguments. Its argument hint reads:

```
[--semester=YYYY-term (default: current)] [--case=[case_id] (for a single case)]
```

`--case` limits the run to one case, so she supplies that matter's case ID in place of the bracketed placeholder:

```
/semester-handoff --case=[case_id]
```

`--semester` names the semester as a year and a term. She can leave it off, because it defaults to the current semester.